Discovery mode is the JWKS (signing key set) setting to use when registering GitHub Actions as an Anthropic federation issuer for Workload Identity Federation with the Claude API. It fits because GitHub publishes its OIDC discovery document and JWKS publicly. When GitHub rotates its keys, Anthropic refreshes them automatically. The issuer values are:

```json
{
  "name": "github-actions",
  "issuer_url": "https://token.actions.githubusercontent.com",
  "jwks": { "type": "discovery" }
}
```